Default Workspace is the name of the workspace that comes with a new Anthropic organization in Claude Models on Google Cloud (Anthropic managed). Setup creates the organization with this one workspace and no others. It differs from workspaces you add later in two ways: you can't rename it, and you can't archive it. Like any workspace, it has its own ID, which begins with `wrkspc_`.